Upgrading a trivia-quiz generator to a Claude 4.6 or later model breaks it at once. Each request ended with an assistant message that started the answer, a technique called prefill:

```json
[
  {"role": "user", "content": "Write a geography question."},
  {"role": "assistant", "content": "Question:"}
]
```

Claude 4.6 and later models, and Claude Mythos Preview, do not support prefilling assistant messages. A request whose last message is a prefilled assistant turn returns a 400 `invalid_request_error` with the message "This model does not support assistant message prefill. The conversation must end with a user message."

The developer removes the trailing assistant message so that the conversation ends with the user turn. To control the shape of the reply, the options are structured outputs on models that support it, instructions in the system prompt, or `output_config.format`.